**Why build Claude Cowork at all if Claude Code already existed?**

The obstacle was the interface. After Claude Code's 2025 release, many non-technical people tried it, but Anthropic says that for others the terminal remained a slightly intimidating place, "a literal 'black box.'" Anthropic therefore built Claude Cowork to extend the agentic capabilities of Claude Code to the same chat interface that people were already using to talk to Claude. Someone who is uneasy with a terminal can get that agentic help in a setting they already know. Anthropic gave this explanation in its article "How people are using Claude Cowork."